`@mcp-codemod-error` is the marker to look for after running the MCP TypeScript SDK's v1-to-v2 codemod, the automated tool that rewrites an `@modelcontextprotocol/sdk` server for v2. It identifies spots that the codemod could not rewrite safely. The mcp-builder skill's SDK v2 guide, in the anthropics/skills repository, finds these markers with a recursive `grep` and then runs the TypeScript compiler with `--noEmit`:

```bash
grep -rn '@mcp-codemod-error' .   # Spots the codemod could not rewrite safely
npx tsc --noEmit
```